**Troubleshooting streaming responses from the Claude API**

These entries reflect the reference answers in the evaluation set of the Claude Cookbook's Retrieval Augmented Generation guide, published July 2, 2024.

*Problem: the stream delivers an error event named "overloaded_error".*
This event can arrive in a streaming response during periods of high usage. It is the streaming counterpart of HTTP status 529, which is how the same condition appears for a non-streaming request. An application whose overload handling looks only for the 529 status needs a second check for the `overloaded_error` event once it starts streaming.

*Problem: the event handler fails on some `content_block_delta` events.*
A `content_block_delta` is a streaming event that carries a delta, meaning an incremental update to a content block in the response. The July 2024 reference answer lists two delta types that it can contain: `text_delta` and `input_json_delta`. A handler written on the assumption that every delta is a `text_delta` has no path for the second type, so check the delta type before processing it.

*Problem: only the text is needed, and it should appear as it arrives.*
With the `anthropic` Python library, call `client.messages.stream()` and iterate over the `text_stream` attribute of the stream. In the loop below, `stream` is the stream obtained from that call.

```python
for text in stream.text_stream:
    print(text)
```

The method name is `stream` on `client.messages`, and the attribute to loop over is `stream.text_stream`.